# Five Mistaken Beliefs About Prompt Caching Costs on the Claude API

Prompt caching reprices the already-processed start of a request at the model's cache-read rate, a small fraction of base input that differs by model. Several plausible beliefs about it lead to higher bills.

**"Caching is a minor tweak."** Across every model and benchmark Anthropic measured, no other single lever saved as much. Agent loops with high hit rates became several-fold cheaper. The result is directional, so a project should confirm it on its own traffic.

**"The 1-hour duration is always the safer buy."** A 1-hour write costs 2x base input, against 1.25x for the default duration. The premium is repaid only by misses that the longer life prevents. When requests start more than an hour apart, the entry expires either way and the default would have been cheaper.

**"A pause can only be bridged by a longer duration."** A keep-alive request sent with `max_tokens: 0` is an alternative. For pauses well under an hour it can cost less than the 1-hour option, and its advantage grows on models with the cheapest cache reads.

**"Any mention of `effort` resets the cache."** Sending the model's default value explicitly is equivalent to leaving `effort` out. Changing top-level `effort` to a different value between requests should be treated as a restart.

**"Dropped thinking blocks are free."** Some models run a preserved-thinking check, which ties thinking blocks to their conversation. Where it is enforced, an invalid history edit gets the request rejected by default. A caller can opt into dropping the failing blocks, which needs a beta header, and those blocks go unbilled. The model may then reason again to replace them, so total session cost can still rise. The set of checked models changes with releases.